A woman who repairs vintage bicycles needs a replacement bracket and wants to describe its shape in words, then adjust it as she goes, instead of building every feature by hand. Claude's Autodesk Fusion connector fits that goal. According to the Claude changelog, it lets users create and modify 3D models in conversation, so both the first version of a part and later changes can be requested by talking with Claude.

One condition applies: the connector requires a Fusion subscription, so she needs one before she can use it. The Autodesk Fusion connector belongs to a group of creative-tool connectors that link Claude to software people already use for making things, a group that also includes Blender and SketchUp. Each does something different, and conversational creation and modification of 3D models is what the changelog lists for Fusion.